During a late shift, an operations engineer named Sofia watches a running agent session in the Claude Console and wants to send something into it. She holds the Developer role, which lets her view session traces, so she expected to be able to interact with the session as well.

Sending events to sessions is a permission of the Admin role in the Claude Console. It applies to active sessions, meaning those that have not been archived. The Developer role's permissions include viewing session traces but do not list sending events. Sofia has two options: she can ask an Admin to send the event while the session is still active, or ask an Admin to change her role assignment. An archived session falls outside the Admin permission, which covers non-archived sessions.